**`BedrockBackend`, `FoundryBackend`, and `AnthropicBackend` getters in Java SDK v3**

`BedrockBackend` returns an `Optional` from `apiKey()` and `awsCredentialsProvider()` in v3 of the Anthropic Java SDK. `FoundryBackend` does the same from `resource()`, formerly `getResource()`, and `AnthropicBackend` returns `Optional<String>` from `apiKey()` and `authToken()`. In v2 each of these gave back the plain value, or `null` when there was none. `apiKey()` on `AwsBackend` and `BedrockMantleBackend` returned `Optional<String>` already and is unchanged.

```java
Optional<String> apiKey = backend.apiKey();
if (apiKey.isPresent()) {}
```